No security escalation from Payments & Trust: that is the constraint on the Claude Enterprise rollout at Pluto, Claude Academy's example organization. To honor it, Pluto postpones one grant. Access to Claude Code for one group does not turn on until the organization's visibility reporting has been set up, so the constraint holds during the wait. The group affected by this delayed grant is Payments-eng.